"Flag only the failures" is the rule that a developer at a streaming service wrote for her nightly review queue of Claude plugins. A colleague suspects that it lets too much through.

The Plugins API for Claude Enterprise organizations returns `reach` (how far the served version reaches on members' machines and beyond) and `content_scan` (its scan result) for each plugin. A security inventory should flag a plugin that meets any of these tests:

- Its `reach` is `remote`, for example because it declares an MCP server or a CLI.
- Its `content_scan.assessment` is `warn`, `fail` or `unknown`.
- Its `content_scan.status` is `errored`, in which case there is no `assessment` to test.

Dropping `warn` is riskier than it looks. A failed scan that was allowed in claude.ai can be reported as `warn`, and nothing in the response shows that it was allowed. Leave `warn` out only if you accept every failed scan allowed there.